Priya merged a small fix into her feature branch and opened the pull request to see what the automated reviewer thought. No findings had appeared, and her first instinct was to start the whole thing over.

Her team uses Code Review, the Claude Code feature that reviews GitHub pull requests and reports through a check run named **Claude Code Review**. Before retriggering anything, she should read that check run's summary. Hers says: "The review session was interrupted before it could finish. A new review of this commit has been queued automatically."

With that message, the right move is to wait for the new review. A replacement is already queued for the same commit. A manual retry is for a different case, where the check is titled **Code review failed** or **Code review timed out** and the summary mentions no automatically queued review.